`mcp_servers` is a read-only attribute list on the `anthropic_beta_agent` data source, which reads a Claude Managed Agents agent in the Anthropic Terraform provider. Every entry has a nested attribute called `url`, and that attribute holds two Strings, `name` and `url`. The inner `url` value is marked Sensitive in the schema, while `name` carries no such marking.

```hcl
output "first_mcp_server_name" {
  value = data.anthropic_beta_agent.example.mcp_servers[0].url.name
}
```